A developer estimating what it costs to let Claude edit files through the Claude API needs two things: the standard input and output token prices of the selected Claude model, and the additional input tokens that the file-editing tool contributes to the request. That tool is the text editor tool, provided under the name `str_replace_based_edit_tool`. It shares its pricing structure with the other tools that Claude can use, so the calculation is ordinary token pricing plus the tool's own input token overhead.